**Should I build error handling or rewrite my tool definitions first?**

*I'm developing an agent with `claude-opus-5-6` on the Claude API, and some of its tool calls skip required parameters. My tool descriptions are about four words each. A colleague says to bounce the bad calls back as errors and move on.*

Rewrite the definitions first. An invalid call, such as one that omits required parameters, usually means Claude didn't have enough information to use the tool correctly. During development, the best approach is to expand the `description` values in your tool definitions and try the request again.

Your colleague's route is also available. You can continue the conversation with a `tool_result` block that has `is_error` set to `true` and names the problem, after which `claude-opus-5-6` can call the tool again with the gap filled.